**In my Windows Zoom Video SDK app I subscribe to a participant's video as soon as `onUserJoin` fires. That's the right place, isn't it?**

No. The Zoom plugin's Windows delegate reference marks this as important: subscribe to video in `onUserVideoStatusChanged`, not in `onUserJoin`. Both are callbacks on `IZoomVideoSDKDelegate`, the interface your app implements to receive SDK events. When a video subscription fails, the SDK tells you through `onVideoCanvasSubscribeFail`, which carries a reason, the user and a handle.

```cpp
void onUserVideoStatusChanged(IZoomVideoSDKVideoHelper* helper,
                              IVideoSDKVector<IZoomVideoSDKUser*>* userList) override {
    // IMPORTANT: Subscribe to video here, not in onUserJoin
}

void onVideoCanvasSubscribeFail(ZoomVideoSDKSubscribeFailReason reason,
                                IZoomVideoSDKUser* user, void* handle) override {
    // Called when video subscription fails
}
```